Before a meeting with her business partner, Mei Ling, who co-owns a small printing company in Johor Bahru, needs to know how last quarter went and which customers still haven't paid. The company's books are in Taokeh, accounting software for Malaysian small businesses, and she has little time to dig through them.

With the Taokeh connector linked to her company, she can put the questions to Claude in plain words. The connector's reading side covers sales, cash, who owes the business money, stock, expenses, payroll, and the profit and loss for any period. She could ask for last quarter's profit and loss, then ask who owes the company money.

According to Taokeh's listing in the Claude marketplace, the figures come straight from the ledger. The answers therefore draw on the live books of the one Taokeh company that the connector is linked to.